`max_retries` sets the retries of the Anthropic SDK client, and the SDK's default is 2. A tool loop that uses async tools on the Messages API, where slow calls get a `"running"` result first and a final result later, should raise it, for example with `max_retries=10`. At the default, a short API overload can end the loop within seconds. The loop's `finally` cleanup block then runs and stops the work that was still in progress, such as a build or a test run.